**The Customer.io plugin for Claude: an overview**

The Claude marketplace carries a plugin named Customer.io, listed at claude.com/marketplace/plugins/customer-io. Its job is to link Claude with Customer.io, and it does so through Customer.io's official MCP connector. MCP stands for Model Context Protocol, and the connector is the component that makes the link between the two products.

The listing describes four areas of work, which fall into two groups.

The first group takes place inside Customer.io's own product areas. In Journeys, the listing says, users can both build and analyze three kinds of object: automations, segments and profiles. In Design Studio, the task it names is drafting emails. The verbs differ between the two areas: "build and analyze" applies to Journeys, while "draft" applies to Design Studio emails.

The second group reaches outward to a user's other software. According to the listing, the plugin lets users add the Customer.io SDKs (software development kits) to their apps. It also lets them set up integrations with their data warehouse, their CRM (customer relationship management system) and other tools. The data warehouse and the CRM are the two kinds of system named explicitly, and the phrase "other tools" leaves the list open.

All four areas are presented in the listing as things done after connecting Claude to Customer.io with that official connector.